On Claude Platform, the workspace with EFS on has one intended audience and one hard exclusion. EFS stands for Enterprise Frontier Safeguards, which a platform can offer to its customers. The platform sends requests through this workspace for customers whose bucket the platform itself holds, each with the customer's user profile ID in the `anthropic-user-profile-id` header. Protected health information must never be sent to it.